An email can go out, or a file can be altered, with no confirmation prompt from Claude when it is working in a user's Microsoft 365 account. This happens in some settings of Claude, Auto among them, when the Microsoft 365 connector is in use. For a user who wants to say yes to every change individually, the step to take before beginning is to set up approval of changes in Microsoft 365.